**Staffing question. Someone mentioned that EFS produces "Safety Cases." Who goes through those, and what category do they fall under in our bucket?**

Your own team reviews them, so plan to assign the work internally. In Enterprise Frontier Safeguards (EFS, in beta), Safety Cases belong to a data category named Safety Correspondence, one of three that can go into customer-owned storage. The same category includes Safety Notices and the Safety Case Responses that you provide. Reviewers should know that Safety Correspondence never contains prompts and responses. Those live in the other two categories: Transcripts, which are readable, and Sealed Safety Data, which is encrypted in Anthropic's format.